For an escape-room puzzle generator, the developer has been searching reply text for words like "ran" and "script" to guess how often Claude tested a cipher by running it. The guess is unreliable, and the Messages API already reports the figure.

When a request includes the code execution tool, which lets Claude run Bash commands and edit files in Anthropic's sandboxed container, usage is tracked in the response's `usage` object. The field is `code_execution_requests`, nested under `server_tool_use`, next to the token counts:

```json
{
  "usage": {
    "input_tokens": 105,
    "output_tokens": 239,
    "server_tool_use": {
      "code_execution_requests": 1
    }
  }
}
```

The logging code that already records `usage.input_tokens` and `usage.output_tokens` can add one more column for `usage.server_tool_use.code_execution_requests`. That replaces the text search with a number taken directly from each response.